**Subagents are configured. Why also enable workflows?**

*My Claude Managed Agents coordinator already delegates batch jobs to copies of itself. Adding workflows seems redundant.*

The two cover different scales. A roster is the list of subagents a coordinator can delegate to. A dynamic workflow run handles work with many pieces, such as hundreds of documents, better than a roster does. In Claude Managed Agents (beta), give workflows to every coordinator whose work splits into independent pieces, and add a `system` prompt line saying when to start a run. These Python arguments to `client.beta.agents.create` do both:

```python
system="Delegate independent sub-questions to copies of yourself. When a request needs dozens of sources read, start a workflow run that reads them in parallel and combines the findings.",
multiagent={"type": "multiagent_20261001",
            "subagents": {"type": "enabled", "predefined_agents": [{"type": "self"}]},
            "workflows": {"type": "enabled"}},
```

One exception: an agent that only delegates a single question's reading to itself disables workflows unless that question spans hundreds of documents.